To see whether a platform has marked its customer active, suspended or blocked, read `account_status` in a Claude API user profile. The kind of customer (`individual`, `business`, `non_profit` or `government`) is `entity_type`, and a two-letter ISO 3166-1 alpha-2 code such as `US` is `country`. The platform's hashes of the email address and name are `email_hash` and `name_hash`, the RFC 3339 UTC time the account opened is `onboarded_at`, and the platform's internal reference is `reference_id`. All are unverified, `null` until supplied, and grouped in `external_user_details`, which is missing under the legacy `user-profiles-2026-03-24` and `user-profiles-2026-08-18` beta headers.